Two engineers at a city permitting office each drew a design for an agent that checks building applications with two Claude models. In the first drawing, a cheap model does the work and phones a stronger one when it is unsure. In the second, the strong model is in charge and farms out the routine reading.

Both designs are multimodel strategies on Claude Platform, and the difference is who runs the loop. The first is the advisor strategy: the smaller model, called the executor, drives and escalates on demand, and the frontier model is consulted for plans and corrections. It is turned on with the advisor tool, a beta feature. The second is the orchestrator strategy: the frontier model drives and delegates the bulk work. It is built with multiagent orchestration in Claude Managed Agents, where an orchestrator agent and its subagents each have their own model.